**Q: In DPA reviews I always have to work out first whether we're controller or processor. I assume vendor-ai-review switches sides the same way depending on the deal?**

It does not. The vendor-ai-review skill in the ai-governance-legal plugin of anthropics/claude-for-legal always takes one side: the team is the deployer or buyer reviewing the vendor's terms. The skill contrasts this with the controller/processor question in a review of a DPA, the document governing data protection obligations, and says "there's no flip." What varies from one review to the next is the input, which may be a standalone AI addendum, terms of service with AI provisions embedded, an acceptable use policy, or a combination of documents.